The build requirements of the Canopy build plan, in Anthropic's archived repository anthropics/riv2025-long-horizon-coding-agent-demo, center on one command:

```bash
npm run build
```

It must produce clean static output in `dist/`: a single `index.html` entry point plus an `assets/` folder of JS/CSS bundles whose content hashes provide cache busting. The output has to work from any static host, be compatible with SPA (single-page application) routing, and handle browser back/forward navigation correctly. It must have no CORS issues and no external dependencies at runtime.